Replacement options for Claude API calls leaving a `limited` sandbox in Claude Managed Agents (beta) are matched to what each call does. A narrow custom tool, run by your application with its input checked, covers calls whose result the agent needs during the session. A self-hosted worker runs on your own infrastructure. Calls that pass work between agents have a conditional option, multiagent orchestration. Whatever fits none of these categories is made from your own machine, CI or servers.